A pull request has been graded, and the team now wants a written report about the same change. In Claude Managed Agents (beta), both jobs can share one session, which keeps its history from the first outcome into the second. A plain conversational question is equally valid at this stage. The precondition is that the first outcome has reached a terminal result on `span.outcome_evaluation_end`: `satisfied`, `max_iterations_reached`, `failed` or `interrupted`. The report then starts with a new `user.define_outcome` event carrying its own description and rubric.